# Why Claude's async tools come with a tool for doing nothing

Async tools on the Claude Messages API let an application answer a slow custom tool call immediately and deliver the real output later. They work on Claude Opus 4.8 and newer models and need no beta header of their own. The design creates a state that ordinary tool use lacks: Claude has finished everything it can do, has nothing to tell the user, and still needs a result. If the platform offered no way to express that state, a model such as `claude-opus-5-6` would be left with two moves. It could check on the work over and over, or it could end its turn with nothing to say. The wait tool is the third move. Ending the turn remains appropriate when Claude has a report or an answer to give.

The smallest valid entry in `tools` has two fields, and neither value varies:

```json
{ "type": "wait_20261101", "name": "wait" }
```

Two properties can be added. One is `cache_control`, which is optional as on any tool. The other is `max_wait_seconds`, the longest that a single wait can last, written as an integer from `1` to `86400`. The API passes that number on to Claude and takes no action when the time runs out, so the application runs the clock.

The waiting itself is also the application's work. A call to `wait` arrives as a `tool_use` block, and the application answers it like a call to any tool that it runs. Declaring the tool makes such a call possible in every response, whether or not any async call is in progress, so the handler must cope with an empty list of running jobs. The SDK's tool runner can't serve as that handler, because it doesn't support async tools.